**Q: We want an AI assistant that helps customers shop, written in Python with the Claude Agent SDK. Is there something closer to our use case than the generic demos?**

There is. Start from the Claude for commerce reference implementation, a complete project that you can fork. It is the suggested starting point for building a shopping agent with the Python Agent SDK, and it serves the same role if you want a merchant agent. If nobody on your team has built anything with the Agent SDK yet, run a minimal agent first, such as the one in the Agent SDK quickstart, which supports Python. After that, fork the commerce reference implementation as your base.